One value in a Claude plugin's manifest must never change after the plugin is released, and it is the one by which people install the plugin and refer to it. A developer should pick something specific to the product and format it as lowercase words joined by hyphens. That value is `name` in `plugin.json`, a separate field from `displayName`:

```json
"name": "expense-reports",
"displayName": "Expense Reports"
```